# Code review: a request builder for Claude API linked billing

These comments cover a module that builds Claude API requests for linked billing, the Claude Platform OAuth feature (beta) in which a customer's Claude organization pays for requests from your app. The module has two paths: one authenticates as the app's operator service account, and the other uses a customer's access token.

**1. The profile header is missing on the service account path.** The builder sets `bill_to: "user_profile"` in `billing_policy` but never says which customer pays. The API answers 400 `user_profile_required`. Put the customer's user profile ID in the `anthropic-user-profile-id` header. The access token path can skip this header.

**2. The header value must be one of our profile IDs.** A helper fills `anthropic-user-profile-id` from our internal account number. An ID that is malformed, or that doesn't match a user profile in our organization, produces a 400 `invalid_request_error` with no error code. Look up the customer's user profile ID instead.

**3. The beta header isn't sent.** Any request that includes `billing_policy` needs the `user-profiles-billing-2026-10-01` beta header. Without it, the result is a 400 `invalid_request_error`, again with no code. A missing or invalid field inside `billing_policy` gives that same 400, so inspect both the header and the object.

**4. The token path accepts any caller override.** With a customer's access token, setting `bill_to: "self"` fails with 400 `invalid_request_error`, and so does naming a different user profile. Route requests that we pay for through the operator service account, and let the token path name only the token owner's profile.